Input artifacts, in the claude-api skill's eval format, are files that a test case for a Claude app consumes, such as a source PDF. They belong in an `attachments` array on the case's `results.jsonl` row:

```json
"attachments": [{"kind":"pdf","ref":"baseline/inputs/case_3.pdf","alt":"source doc"}]
```

The full viewer, `build-report.mjs`, renders them above the first user turn of the transcript. Output artifacts follow a different rule and are attached to the trace turn that produced them.